**Model preference hints in MCP Sampling**

The `hints` array lets a Model Context Protocol (MCP) server suggest models or model families in a Sampling request. Hints are substrings matched flexibly against model names and evaluated in order of preference:

```json
{
  "hints": [
    { "name": "claude-3-sonnet" },
    { "name": "claude" }
  ]
}
```

Clients SHOULD respect these model preference hints. They remain advisory, however, and the client makes the final model selection. Sampling, which lets servers request LLM completions through clients, is deprecated as of protocol version `2026-07-28`.